**Will a nightly member sync break after its author is deprovisioned?**

No. Picture an IT engineer who wrote a nightly job against a Claude Enterprise organization and has since been deprovisioned by the identity provider. The engineer can no longer get in, but the job still authenticates. Removing or deprovisioning someone ends only their personal access. The job's credential is an Admin API key, which the organization owns, and one made in claude.ai has no expiration date.